Writing code, spinning up browsers, testing their own changes and delivering merge-ready pull requests (PRs) in parallel were the things Cursor wanted its coding agents to be able to do. To make that possible, the company gave each agent a separate, isolated virtual machine (VM). These are Cursor's cloud agents, described in the Code with Claude session "Giving coding agents their own computers: how Cursor built cloud agents."